**Q: Before I run it: what information does `ant auth status` actually print? Just "logged in / not logged in"?**

It prints more than that. The command in `ant`, the Claude Platform CLI, names the credential source that the CLI selected, which is one of five types:

- API key environment variable
- OAuth sign-in
- Federation
- Google Cloud
- Profile

Alongside the source, it prints the active profile (the one used by commands that don't name a profile), the workspace that the active token is scoped to, and the configuration directory paths. Those details help when you need to work out why a workload used an unexpected credential or workspace. The output is a status report and not a health check, so don't base scripts on the command's exit status.